# Questions a platform asks before taking on a customer-held bucket

These answers apply to Enterprise Frontier Safeguards (EFS) on Claude Platform, where a company registers an Amazon S3 or Google Cloud Storage bucket that belongs to one of its customers.

**Can attaching a customer's bucket affect our own storage?**
It can. The attach may affect whether Transcripts and Safety Cases arrive in the buckets of your organization, your own among them. During the beta, raise it with your Anthropic account team first, and do likewise before registering a customer's key.

**What information should we request from the customer?**
Ask for a new bucket name and the region. Add the AWS account ID for S3. For Cloud Storage, ask for both the Google Cloud project number and the project ID.

**Could we connect the bucket now and assign the customer's user profile next week?**
No. The profile is set during connection or not at all, and a bucket lacking it can end up holding other customers' data.

**We already have a credential for onboarding customers. Does it cover the storage calls?**
Use a different one. Registering the bucket relies on the Admin API calls for customer-owned storage, authenticated with the credential for S3 or Cloud Storage requests.

**How much of a Cloud Storage setup falls to the customer?**
Only the Google Cloud steps. You supply the Terraform file and two `terraform` commands from the Claude Console, which carry the customer's user profile ID. You handle the rest, and the customer reports any failures to you.